Sign-in, organization settings, and model inference for the standalone Claude Code command-line tool all depend on one address when the tool is used through Claude for Government. A network administrator deciding what to allow needs to permit HTTPS traffic on port 443 to it. The value is found in the managed settings that connect Claude Code to Claude for Government, and it is the Claude for Government gateway address.